**So I hit a 409 while working with external keys in the Claude API, and I assumed it meant the key was rejected as invalid. Is that what happened?**

No, the 409 isn't a verdict on the key's validity. Among the Claude API's External Keys errors, HTTP status 409 belongs to `external_key_changed`, which means that the external key changed while the request was validating it. The remedy is to send the request again. A key that fails Anthropic's validation produces a different error, `external_key_validation_failed`, with HTTP status 400. The `details` object of the 409 error has the type `ExternalKeyChangedErrorDetails` and contains `error_code: "external_key_changed"`.